**Q: We're choosing between connecting one Slack workspace and connecting our whole Enterprise Grid to Claude Tag. What gets set up in each case?**

Set up means that Claude Tag holds a settings record and the workspace has an API ID. When an organization owner connects a single workspace in claude.ai, that workspace is set up. When an owner connects an Enterprise Grid, up to 200 of its workspaces are set up, and this happens shortly after the connection is made.

For a Grid workspace that isn't set up, a lookup by Slack ID in the Claude Tag API (beta, Claude Enterprise organizations only) returns `404`, not an empty list. An owned workspace in that state becomes set up on Claude's first use there or on your first Set Up Slack Channel request for one of its channels.